Client View is a way of using the Zoom Meeting SDK for Web in which a Zoom meeting is embedded in a web application as a full page. The meeting takes over the page and shows an interface identical to the Zoom Web Client. The Client View skill of the Zoom plugin, in anthropics/knowledge-work-plugins, describes it as best for quick integration with the standard Zoom UI, where little customization is needed.